Priya's nightly job at a design agency looks up a list of directory integrations to see which ones staff have asked for. It works for most entries, yet a few come back as "not found", and her monitoring pages her each time as though something broke.

For the Get Connector Request endpoint, `GET /v1/organizations/connector_requests/{directory_connector_id}`, this can be normal. It returns `404` when no current member of the organization has asked for that connector. Only current members count.

A `404` has other causes too: omitting the header `anthropic-beta: ce-connectors-2026-09-16`, or passing an `organization_id` the key may not read. Because Priya's other lookups succeed with the same headers and key, she can record these entries as having no request from current members and stop alerting on them. The endpoint is part of the Connectors API, in beta for Claude Enterprise organizations only.